**cookbook-audit: conclusion anti-patterns**

The cookbook-audit skill in Anthropic's claude-cookbooks repository names three anti-patterns in a notebook's conclusion. One is the generic summary, for which it gives the example "We've demonstrated how the SDK enables...". Another is simply restating what the notebook did without guidance. The last is not mapping back to the stated learning objectives. The skill's preferred alternative is actionable guidance on applying the lessons to the user's specific context.